**Dropping "apply for EFS access" from a checklist**

*A teammate's checklist for Claude Platform on AWS opens with "apply for access to Enterprise Frontier Safeguards." We have approved-company status. Should that line stay?*

Remove it. An approved company doesn't request access to Enterprise Frontier Safeguards (EFS) on Claude Platform on AWS or on Claude Models on Google Cloud (Anthropic managed). That exemption depends on the approved status you mention. Replace the line with the real first task: an admin accepts the terms, starting from **Open Verification Portal** on the Claude Console's Grants or Programs page. Follow it with a request to your Anthropic account team for the remaining steps, which wait for the team's confirmation that your organization can offer EFS to customers.